To look up a single plugin marketplace whose ID is already known, a Claude Enterprise organization sends a `GET` request with that ID as the last segment of the path. Marketplace IDs are strings that begin with `marketplace_`, and the value fills the `marketplace_id` slot in `/v1/organizations/plugin_marketplaces/{marketplace_id}`. This call is Get Plugin Marketplace, part of the Claude API's beta Plugins API, which is unavailable to Claude Platform (Claude Console) organizations and to those with HIPAA readiness enabled.